Closing the terminal shell used for administration is the simplest way to reverse the environment changes made while signing in to Claude Platform's Admin API with the `ant` CLI. Those changes never reached other shells: the API key variable was unset and the access token was exported only in that one. Anyone who prefers to keep the shell open should run `unset ANTHROPIC_AUTH_TOKEN` and, if they normally rely on an API key, assign `ANTHROPIC_API_KEY` again.